Arjun, an IT administrator, copied a `source` object from his Claude Code settings into a plugin listing in `marketplace.json`. It says `"source": "git"`, and a teammate tells him that type doesn't belong there.

Claude Code has two kinds of source with overlapping names. A marketplace source says where the marketplace file comes from, and a plugin source says where one plugin comes from. `git` exists only as a marketplace source, while `git-subdir`, `archive`, and `command` exist only as plugin sources. `url`, `github`, and `npm` exist as both.

`url` changes meaning between the two. For a marketplace it is a direct link to a `marketplace.json` file, and for a plugin it is any git repository. Arjun's plugin entry therefore becomes:

```json
{ "name": "helpdesk", "source": { "source": "url", "url": "https://git.example.com/helpdesk.git" } }
```